To keep man-in-the-middle attacks away from connections between AI agents and the services they call, Anthropic recommends pinning the certificates that are expected. It pairs pinning with validation on both ends of the connection, so the client's certificate is checked as well as the server's, and with monitoring of certificate transparency. Together these practices are called mutual TLS with certificate pinning, which Anthropic's guide "Zero Trust for AI agents" places at Enterprise, the middle of its three tiers, for service authentication.